# Decision guide: where each kind of content goes in a Claude support prompt

When you build a support agent on the Claude API, the kind of content determines its place in the prompt. The placements below come from Anthropic's Acme Insurance chatbot, a Python project using Claude Opus 5.6.

**Does it define who the assistant is?** Put it in the system prompt. Acme's role prompt is a standalone constant:

```python
IDENTITY = """You are Eva, a friendly and knowledgeable AI assistant for Acme Insurance
Company. Your role is to warmly welcome customers and provide information on
Acme's insurance offerings, which include car insurance and electric car
insurance. You can also help customers get quotes for their insurance needs."""
```

`IDENTITY` stays out of `TASK_SPECIFIC_INSTRUCTIONS`, the string that joins the remaining prompt sections. Although it is tempting to load everything into the system prompt, Anthropic's advice, which this Claude Opus 5.6 project follows, is that Claude works best with the bulk of the content in the first `User` turn. Only role prompting is excepted.

**Is it a fixed fact about the company or a product?** Wrap it in `<static_context>` and `</static_context>` tags inside its string. Business hours, coverage types and optional extras such as roadside assistance are all stored this way.

**Is it a do or a don't?** Add it to the numbered list in `ADDITIONAL_GUARDRAILS`. Such instructions might come from brand guardrails or support policies.

**Is it a sequence of behavior, such as preparing to use a tool?** You can show it in a sample interaction. Acme's `get_quote` tool requires a vehicle's make, model, year and mileage along with the driver's age. The quote sample has the assistant ask for the make and model, the year, the miles driven and the primary driver's age, then say it will use the quoting tool after receiving the answers.